# Code review: a `DELETE` rule in an Agent Proxy request hook

This `request` script is a hook for Claude Code's self-hosted Agent Proxy, which runs it before Anthropic checks a request. Exit 0 passes the request, and exit 2 blocks it with a 403 whose body is the hook's standard error.

```sh
#!/bin/sh
read -r method target _ || exit 1
host=${target#*://}
host=${host%%[:/]*}
case "$host" in
git.example.com) ;;
*[!0-9.]*) exit 0 ;;
esac
if [ "$method" = DELETE ]; then
  echo "deletes are blocked by our proxy rules" >&2
  exit 2
fi
exit 0
```

**Behavior.** The hook blocks `DELETE` to `git.example.com` or to any IPv4 address and passes everything else. It assumes that `SELF_HOSTED_AGENT_PROXY_STRIP_HEADERS` names the override headers `X-HTTP-Method*`, `X-Method-Override`, `X-Original-*`, and `X-Rewrite-URL`. Confirm that setting before you deploy.

**Method check.** The script looks only at the method in the request line. If the Git host honors a `_method` parameter, the rule needs to match the way that server reads it.

**Block message.** The fixed text is a good choice. A block or an answer comes before any session is checked, so it should hold only what you would give any client that can reach the proxy. If a later version repeats request text in a response, that text must be escaped.

**Future body rules.** This version never reads the body. If a rule that does read it gets added, it has to handle truncation. When `CLAUDE_AGENT_PROXY_BODY_TRUNCATED` is `1`, the hook got only part of the body while the proxy still forwards all of it, so such a request should be blocked:

```sh
if [ "$CLAUDE_AGENT_PROXY_BODY_TRUNCATED" = 1 ]; then
  echo "request body too large to check" >&2
  exit 2
fi
```